`supplier-quote-request`, from the Claude for Manufacturing plugin, runs on an uploaded drawing and pasted quantities with no connector. Without the ERP (NetSuite or Infor M3), though, there is no item-master revision to check the drawing against, so the revision comparison cannot clear. The skill reports it as unverified and treats the RFQ package as blocked until someone confirms the revision. It asks for usage volumes directly and takes supplier candidates only from the Plant context approved table, by ID, asking for names where they are missing.